**Aren't `"disabled"` and `"between_tools"` just two names for the same thing in the Claude API?**

They're different in how much thinking they remove. On the Messages API, `thinking.type` set to `"disabled"` covers the whole turn: a model that accepts it, such as Claude Haiku 5.5, doesn't think at any point, and the response holds only text and tool calls. `"between_tools"`, the value for Claude Sonnet 5.5, is narrower. It skips the thinking that would come up front, while progress updates continue to arrive as thinking blocks. You don't get to pick between them for a given model, because a model accepts one of the values or neither. Claude Haiku 5.5 and Claude Sonnet 5.5 both require `high` effort or lower for this.